With more than one MCP tunnel in play, ask which tunnel a certificate authority was registered for. On Claude Platform, where MCP tunnels are a research preview, a proxy that logs `tls handshake failed` has had its certificate rejected by Anthropic during inner TLS, the TLS session between Anthropic and the proxy. Trace the server certificate back to its issuer, then verify the per-tunnel requirement: the signing CA is registered with Anthropic for this tunnel.